`computer_toolset_20260801` and `browser_toolset_20260801` are the tool types for Claude's computer use toolset and browser use toolset. On Amazon Bedrock's `bedrock-runtime` endpoint, you enable either one by placing an entry of that type in the request's `tools` array. Access is through the InvokeModel API and is limited to select models. The two toolsets share a single list of supported models, so any model that accepts one of them on `bedrock-runtime` also accepts the other.